**I ran the setup container for my Claude Platform MCP tunnel using programmatic access. It exited cleanly. Where did my token and domain go, and how do I start everything?**

The setup component, the one-off container that provisions the tunnel through Workload Identity Federation, saves both values as files in the `data/` directory of your Docker Compose deployment. From inside `mcp-tunnel/`, load the domain first, because the proxy config needs it:

```bash
export TUNNEL_DOMAIN=$(sudo cat data/tunnel-domain)
```

Once `config/mcp-proxy.yaml` is written, load the token and bring the stack up:

```bash
export TUNNEL_TOKEN=$(sudo cat data/tunnel-token)
docker compose up -d
```

Compose takes `TUNNEL_TOKEN` from the host environment with no default, so repeat that export in each new shell and after a reboot. MCP tunnels on Claude Platform are in research preview.